Adopting fast mode in the Claude API starts with five checks. The first is whether the chosen model is supported and, if so, whether it is one that needs a beta header. The others are platform availability, access, rate limits, and what fast mode can't be combined with. Claude Platform gives the answers to all five at `https://platform.claude.com/docs/en/build-with-claude/fast-mode.md`.